An editor at a news wire refuses to let anyone even try a lower-effort setup for the headline suggester built on the Claude API, sure that it would hurt quality. The developer's workaround has been to strike risky-looking ideas off the list untested.

A measured latency search, which weighs many speed-ups on an eval, gives the quality bar a narrower role. The bar, whether the user chose it or it is the default, decides which configurations are kept. It never decides which are tested, so a hunch about quality is no ground for leaving the lower-effort configuration (a combination of model, effort and thinking) unmeasured.

The editor's concern is met by writing the bar down beforehand with its number and a test. An example test: the lower end of the interval over tasks is at or above the bar.